**What is the LeanData MCP I see in the Claude marketplace?**

The LeanData MCP is a plugin listed in the Claude marketplace that connects Claude to LeanData Orchestration and Scheduling. Its one-line description reads: "Connect Claude to LeanData to administer pools, manage meetings, and audit routing." The idea is to run LeanData conversationally, by typing requests to Claude in ordinary language. The listing separates what admins can do, such as changing pool membership or explaining how a record was routed, from what reps can do, such as getting their booking links or rescheduling a meeting.